The C3 Framework inquiry arc, as the social studies reference of Anthropic's `k12-lesson-plan-creation` skill describes it, has four parts. First comes developing compelling and supporting questions, which sparks curiosity and drives a unit. Second is applying disciplinary concepts and tools from civics, economics, geography and history. Third is evaluating sources and using evidence, which covers disciplinary literacy and critical thinking. Last is communicating conclusions and taking informed action, the civic application.